# Handling the approval callback in Linked billing

Linked billing, part of the Claude Platform OAuth beta, lets a customer's Claude organization pay for Claude API requests that your app sends. Once the customer approves your app, `auth.claude.com` sends their browser to your redirect URI. Your back end then works through these steps in order.

1. **Verify `state`.** Your back end created and stored a `state` value when it started the approval. The callback must carry the same value, which shows that the same browser came back.
2. **Verify `iss`.** The value must be `https://identity.anthropic.com/users`, which shows that the callback came from Claude. Stop if `state` or `iss` is absent or different from what you expect.
3. **Look for `error`.** A callback that has an `error` parameter in place of a code means that no connection was made.
4. **Exchange the code immediately.** The authorization code lasts 5 minutes. Send it with three things: the PKCE code verifier (the random secret that proves your back end started this approval), the redirect URI that you put in the pushed authorization request (the back-end request that passed the approval's details), and a client assertion.
5. **Save the response.** The OAuth tokens come back from the exchange a single time.

The last step is easy to skip, because requests that you bill as your own operator service account don't use the customer's OAuth tokens. Keep them anyway. They are required if you want to use a separate credential for each customer. A refresh token, which you get only if you asked for the `offline_access` scope, is especially costly to lose: the only way to obtain it again is to unlink the customer and have them link once more.